Community feedback on MCP governance reported that it was not always clear which decisions a Working Group could make alone and which required Core Maintainer approval, leading to hesitation and bottlenecks. Listing each decision type beside its required approval shows the line between autonomous decisions and escalated ones. Interest Groups need no such list, since their output is recommendations rather than binding decisions. The Model Context Protocol proposal SEP-2149 (created 2025-01-15, Final) builds this list into Working Group charters as an explicit authority table.